**Q: Can one Agent SDK hook cover all of Write, Edit and NotebookEdit, or do I register it three times?**

Register it once with a multi-tool matcher. A matcher is the pattern that the Claude Agent SDK tests against the tool name, and a multi-tool matcher shares one callback across related tools. A pipe-separated exact list names each tool, so `Write|Edit|NotebookEdit` triggers the hook for those three file modification tools. In Python, under the `PreToolUse` event that fires before a tool call:

```python
options = ClaudeAgentOptions(
    hooks={
        "PreToolUse": [
            HookMatcher(matcher="Write|Edit|NotebookEdit", hooks=[file_security_hook]),
        ]
    }
)
```

The TypeScript entry is `{ matcher: "Write|Edit|NotebookEdit", hooks: [fileSecurityHook] }`. Both hook names stand for a callback that you write.